Triple Whale is one of the companies in Powered by Claude, the curated list on Anthropic's claude.com site of businesses that use Claude. Its entry describes it as "the agent-powered intelligence platform for faster, more confident decisions across your business." The directory places Triple Whale in a single category, Business intelligence.